No errors appear in the logs of a genealogy site's assistant, yet once in a while a completed family tree search goes unreported, and Claude asks to keep waiting. Looking at the history, the developer spots an assistant entry with nothing in it just before the search output.

The search is an async tool call on the Claude API: a running result first, then the findings as a late result. A response that ends Claude's turn during such a call can be empty, meaning that its `content` has no blocks. This loop saved every response, including that one.

The API accepts an empty response in `messages` with the late result after it, which explains the clean logs. Claude, however, might then call `wait` and not report the result. The loop should check each turn-ending response for empty `content` and leave such a response out of `messages`.